**How a single-shot `query()` ends on an error**

A single-shot `query()` call in the Claude Agent SDK first yields its error result message and then throws (TypeScript) or raises (Python). Left uncaught, that exception stops the code that comes after the loop, including any follow-up, continue or resume query. The message loop therefore belongs inside `try`/`catch` in TypeScript or `try`/`except` in Python. This Python fragment runs inside an async function:

```python
from claude_agent_sdk import query, ClaudeAgentOptions, ResultMessage

try:
    async for message in query(
        prompt="Analyze the auth module",
        options=ClaudeAgentOptions(allowed_tools=["Read", "Glob", "Grep"]),
    ):
        if isinstance(message, ResultMessage) and message.subtype == "success":
            print(message.result)
except Exception as error:
    print(f"Session ended with an error: {error}")
```